**What security certifications does Anthropic have, and where do I get the paperwork? Our board is reviewing Claude.**

Anthropic holds three: SOC 2 Type II, ISO 27001:2022 and ISO/IEC 42001:2023, the last of which covers AI management. Reports and certificates are available from the Anthropic Trust Center. Some of them are available only on request, so you may need to ask for a document instead of downloading it directly. The Claude Team and Enterprise plans have the same security certifications, so your choice between those two plans doesn't change this answer. The Trust Center is also the place where your board can review Anthropic's security details for itself.